Outcomes from phase 1 through to market appear in a single reference table for miniprotein developability. A candidate discontinued in phase 1 is represented by its parent, the de novo interleukin-2 mimetic Neoleukin-2/15. A stop after phase 2 is represented by bispecific single-domain vobarilizumab. A phase 3 that missed its primary endpoint is represented by residues 244–340, the adnectin domain, of the Fc fusion taldefgrobep alfa. Trivalent single-domain ozoralizumab reached the market in Japan. These entries come from Binder Gauntlet's back-tests page, which relied on public record without re-verifying it.